Inside a birdwatching app's codebase sits a hand-kept allowlist. Before the app asks for the field-guide passage behind an identification tip, it checks the model name against that list, and someone must remember to edit it whenever the team tries another model.

The list guards a restriction that does not exist. The app uses citations, the Claude Platform feature that returns the document passages supporting Claude's statements, and citations are available on every Claude model. The Messages API supports them on all models, with none excluded. Whether the request names `claude-haiku-5-5`, `claude-sonnet-5-6` or `claude-opus-5-6`, this Python `document` block enables them:

```python
{
    "type": "document",
    "source": {
        "type": "text",
        "media_type": "text/plain",
        "data": "The wren holds its tail upright. The dunnock does not.",
    },
    "title": "Field guide",
    "citations": {"enabled": True},
}
```

The one availability limit concerns the API: Claude Managed Agents does not offer citations.